Did a given Claude API request use the code execution tool? The response answers this in its `usage` object, which holds `input_tokens`, `output_tokens` and a nested object for server-side tools. A response that reports one code execution request contains this fragment inside `usage`:

```json
"server_tool_use": {
  "code_execution_requests": 1
}
```

The value to read is therefore `code_execution_requests`, found under `usage.server_tool_use`.